Setting `fallbacks: "default"` asks the Claude API to retry refused requests on a recommended model through server-side fallback, but it doesn't guarantee an answer. Being eligible for fallback and having a recommended model are separate conditions. A refusal category that isn't excluded from server-side fallback can still have no recommended model, and in that case the request stays refused.